**Q: I'm new to Claude for Manufacturing. If I ask it for a quote, I assume it can just save a file and point me to it without showing the text. Is that right?**

No. The plugin's shared reply rules class a quote as a "document", meaning something a person reads, signs or sends. The term also covers the cost sheet, the NCR (nonconformance report), the 8D, the RFQ (request for quotation) package, an email draft, the morning report and the intake form. Skills are told to print a document in the reply, in full. Saving a copy to a file as well is fine, but a file instead of the reply is not, because the person reads the reply and every delimited block and outbound check lives there. Whole reports saved as an openable page are a separate exception.